A board-game recommendation app stores a small record per player on Claude Platform, and a developer proposes using its free-form field as a catch-all for anything known about the person. His reasoning is that the company's own encryption key protects the workspace anyway.

Those records are user profiles, and customer-managed encryption keys (CMEK) don't cover their fields. Profile fields such as `name` and `metadata` are encrypted with Anthropic's key. Sensitive personal data should not be stored in profile `metadata`, so the catch-all plan needs trimming to non-sensitive values, such as a favorite game genre.

The same limit applies to the team's own accounts. Account data for users in the organization, which includes names, email addresses, and profile pictures, is encrypted with Anthropic's key and not the customer's. User profiles remain available under CMEK.